Community manager Theo asks Claude to share a newsletter draft in three other Slack channels, and it can't post in any of them. Claude never joined the first, the second is a Slack Connect channel, and the third has guests.

Claude Tag, Claude working inside Slack, posts only into a public channel in the same workspace that Claude is a member of. For the first channel, Theo sends `/invite @Claude` from inside it when asking from a channel; when he asks from a DM, approving the post adds Claude.

The second is out of reach: Claude can't post into a Slack Connect channel or a channel shared across workspaces, wherever he asks from. The third works only when the **How should Claude work in channels with guests** setting covering that channel is **Full access**.